Obituary drafts on a local newspaper's writing tool occasionally stop after two sentences, yet the HTTP status log shows nothing unusual. The tool streams from the Claude Messages API with `"stream": true` and a homemade reader that keeps only text events.

The cause may be inside the stream itself. During periods of high usage, the API might report overload as a server-sent event:

```sse
event: error
data: {"type": "error", "error": {"type": "overloaded_error", "message": "Overloaded"}}
```

Without streaming, this `overloaded_error` would normally correspond to an HTTP 529, which is the status the developer had been searching for. The reader needs a branch for events named `error` that checks the inner error type and marks the draft as unfinished. Code built on an Anthropic SDK doesn't receive this event; the SDK ends the stream and the reading code gets an error.